A sales-email assistant shows a green "billing connected" badge for an account whose requests have started failing. The developer searches for a notice from Anthropic about the change and finds nothing.

No notice is sent. With Linked billing in Claude Platform OAuth (beta), customers can unlink your app whenever they like from their Linked platforms page at platform.claude.com/keys/linked-platforms, and Anthropic doesn't tell you when that happens. New requests that bill the customer typically stop within about 10 seconds, whoever unlinked. A stored flag such as the green badge can therefore be out of date. Your product has to check for itself whether the customer is still linked: when a request is refused, before billing, or on a schedule.